**Before running `docker compose up -d --force-recreate cma-server`**

This command recreates the server container of a self-hosted Claude Managed Agents stack, for example after a change to its memory limit:

```bash
docker compose up -d --force-recreate cma-server
```

Wait first for sessions to go idle and for their sandboxes to stop, so that sessions aren't interrupted and unsaved memories aren't lost. Run it in a terminal where no `ANTHROPIC_`, `CMA_`, `SSL_CERT_` or proxy variables are set. Use the same `COMPOSE_FILE` value or `-f` options that started the stack.